**What is the MCP Infrastructure Working Group actually for?**

It is one of the Model Context Protocol (MCP) project's Working Groups, often shortened to Infrastructure WG, and its job is to build and maintain the infrastructure and automation that the project shares. The aim is to make routine administration self-service: maintainers and contributors should be able to complete ordinary administrative tasks on their own. "Infrastructure" here means the project's own operational setup, such as accounts and access, GitHub administration, meetings, hosting and publishing. Designing the protocol itself is not part of this group's work.